**Q: At what level is data handling scoped for Claude on Microsoft Foundry? I'm trying to work out whether it follows our Claude Console organization or something on the Azure side.**

It follows the Azure subscription. Anthropic configures what it retains from Foundry calls for each subscription individually. Legacy zero data retention (Legacy ZDR) is enabled for a given subscription, and so is the HIPAA configuration.

Your Claude Console organization doesn't come into it: the retention settings there, including zero data retention of any kind, don't apply to calls made through Microsoft Foundry. To learn how a particular subscription is configured, ask your Anthropic account team or your Microsoft seller.